A graduate student named Tomás studies how AI agents connect to workplace tools. He has been reading through a public collection of plugins for @claude and thinks that he may have spotted a weakness. Before he writes it up, he wants to know how the maintainer regards outsiders who look for such problems.

The security policy of the anthropics/claude-tag-plugins repository, kept in its SECURITY.md file, gives Anthropic's stated position. Anthropic writes: "The security of our systems and user data is Anthropic's top priority." It continues: "We appreciate the work of security researchers acting in good faith in identifying and reporting potential vulnerabilities."

That appreciation is addressed to researchers acting in good faith, and it covers both identifying and reporting potential vulnerabilities. If Tomás validates what he found, the same policy asks him to report it through the submission form on HackerOne, where Anthropic's security program is managed.